Lena does IT support for a small architecture studio and wants a cluttered workstation cleaned with as few interruptions as possible. She already knows that the temporary files and repeat downloads on it are worthless.

In a Claude Desktop organizing task, Claude asks before deleting anything that looks important. Lena can cut down on check-ins by stating her rules upfront: if certain file types are always junk, such as .tmp files or duplicate downloads, she should say so in her first message. She might write, "Organize this desktop by file contents. All .tmp files and duplicate downloads are junk." The clearer her rules, the more Claude can do without stopping to ask her. She should still look over the "Cleaned up" list of removals in the final summary to confirm it holds only real junk.